**Q: How do I calculate the expiry of the token that Anthropic returns from a Workload Identity Federation exchange?**

Take two numbers and keep the smaller: the federation rule's `token_lifetime_seconds` (default 3,600) and twice the time left on the JWT that your identity provider issued. The result never drops below 60 seconds.

With a rule set to 3,600 seconds:

- A JWT with 45 minutes left doubles to 5,400 seconds, so the rule's 3,600 applies.
- A JWT with 5 minutes left gives a 600-second access token.
- A JWT with 20 seconds left doubles to 40, which the floor raises to 60.

The JWT-based limit keeps the Anthropic access token from outliving the upstream identity that it came from by more than a small margin.